Marcus leads an account management team. Whenever a colleague drops a customer's name into the team channel or asks about something still open, he wants Claude to respond. He doesn't want it joining lunch plans or the hunt for a meeting time.

Claude Tag takes this kind of guidance as an ordinary message in the channel. Marcus names both the messages that deserve a reply without a direct tag and the ones to avoid:

```
@Claude remember for this channel: when someone posts an account name or asks about an open item, reply even if nobody tagged you. Stay out of scheduling and social chatter.
```

Claude saves the line to the channel's notes and weighs it when deciding whether to reply. To check the result, Marcus posts one untagged message that the line covers and one that it excludes, and he sees which of the two Claude answers.